The parameter named `fallbacks` is the server-side route to refusal fallback, that is, falling back after a refusal, in the Anthropic SDK example programs. Its counterpart on the client side is middleware: the client-side examples work by registering it. Both routes appear in runnable form under `examples/` in the SDK repositories for Python, TypeScript, Java, Go, Ruby, C# and PHP, while the Rust SDK repository has no example of either.